Both jobs, one job or neither: that is how much of the certificate work the setup component in a Claude Enterprise MCP tunnel stack can be given. The first job is creating and adding the certificate authority (CA), and the second is issuing and renewing the server certificate. Leaving both to the component is the setup token option. Leaving it only the server certificate is "your own CA." Leaving it neither is "your own server certificate."